Everyone who can mention Anthropic's Slack analytics bot has the bot's data access: with no per-user row-level security, anyone in the channel can ask about whatever it can read. Anthropic's data team, writing in August 2026, still called the design right, since it avoids requiring direct warehouse credentials for every Slack user. The team urged deliberate permissioning because mistakes are easy to make and hard to reverse. The cause of this shared access is that Claude Tag runs its warehouse queries under a service account instead of the asker's identity.